No user profile ID on the bucket registration, and no key attachment yet: these are the two settings to apply when a company offering Enterprise Frontier Safeguards (EFS) on Claude Platform connects its bucket by API. A company that doesn't use a customer-managed key only has the first to think about. One that does should create the key, validate it and then pause. The Admin API steps concerned are named **Register the bucket** and **Create and validate your key**.